Free members of a chess-coaching site get Claude Sonnet 4.6 and paying members get Claude Opus 4.6, both with a function that evaluates board positions. The developer started building separate overhead constants for the two tiers.

One pair of constants serves both. When a Claude API request includes `tools`, the API adds a system prompt that enables tool use, and these two models share its size. With `tool_choice` set to `auto` or `none` it is 497 tokens, and with `any` or `tool` it is 589 tokens, assuming at least one tool is provided. So the constant should be keyed to the `tool_choice` value: 497 where Claude decides whether to evaluate the position, 589 where the site requires the call. The evaluation tool's schema, the `tool_use` blocks and the `tool_result` blocks add further tokens, and each model's own price still applies.